**What goes in `{target}` for plugin installation settings?**

*I tried our group's display name, "sales", and got a 400. Claude Enterprise Plugins API.*

An installation setting controls who can use an organization-owned plugin, and the `{target}` in `/v1/organizations/plugins/{plugin_id}/installation_settings/{target}` takes one of two forms. The literal `organization` addresses the organization-wide setting. A group ID beginning with `rbac_group_`, such as `rbac_group_01F3xQqQzXyWvUtSrQpOnMlK`, addresses that group's setting. Anything else, including a group name, returns `400`.

Look up group IDs with `GET /v1/organizations/rbac_groups`, which needs the `read:rbac_groups` scope. When you set a group's setting, the group must be one your organization can see in that list. If it is not, the request fails with `404`.